**Q: My MCP client keeps one global set of seen event IDs and drops repeats. Now my "messages from this person" subscription misses messages that "messages in this channel" already received. Isn't the same ID always a duplicate?**

It isn't, and the global set is the bug. The MCP Events extension (SEP-3415, Final, created 2026-10-05) scopes deduplication by `eventId` to a single subscription, defined by its `name` and `arguments`, whichever delivery mode carries it. One upstream event can match several subscriptions, and it then arrives on each with the same `eventId`. Each subscription is meant to receive it.

Track seen IDs per subscription instead. Within one subscription, a repeated `eventId` is a real duplicate that you can discard, for example across polls after a crash and restart.